An invoice may lack a note or a currency, so Claude needs a way to return null for each. In a structured outputs schema, a plain field lists two types:

```json
{ "type": ["string", "null"] }
```

A field that uses `allOf`, `const`, or `enum` is split across `anyOf` branches:

```json
{
  "anyOf": [
    { "type": "string", "enum": ["USD", "EUR"] },
    { "type": "null" }
  ]
}
```

Both forms replace the OpenAPI keyword `nullable`, which the Claude API rejects. Note that null-allowing properties are counted against the union type limit on Claude 5.5 and earlier models.